**Text first, signature second**

Signing a PDF form is usually a different job from typing into it, because signature fields tend to be separate from text fields. The PDF Viewer plugin in anthropics/knowledge-work-plugins handles this with an order of work and two commands. Claude is told to finish the text entries under `/pdf-viewer:fill-form`, and only then to pass the task on for the signature image. The command that takes over is `/pdf-viewer:sign`.